`"titles"` is the `display` value in the Claude API's `thinking` field that requests thinking titles, which show what Claude is working on in place of summaries. The feature is in beta, and the request must include the `thinking-display-titles-2026-12-01` beta. Two limits apply. Titles go only to streaming requests, and not every thinking block gets one.